Runners using a marathon-training coach complain that "tonight's easy run" shows up at odd hours. The app knows each runner's timezone from their phone, and its Python developer is hunting for a special SDK call that hands such background to an agent already in conversation.

In Claude Managed Agents (beta), the method is `client.beta.sessions.events.send`, the same one that sends `user.message` and `user.interrupt` events. Give it the session ID and an event of type `system.message`, which supplies privileged system-level context:

```python
client.beta.sessions.events.send(
    session.id,
    events=[
        {
            "type": "system.message",
            "content": [
                {
                    "type": "text",
                    "text": "The user's current timezone is America/New_York.",
                },
            ],
        },
    ],
)
```

The timezone then applies to the accompanying turn and all later turns. This requires a model that supports `system.message`; when the agent's primary model does not, the API rejects the event with a validation error.